**Manual setup of the assistant-ui Managed Agents quickstart**

The assistant-ui × Claude Managed Agents quickstart can be set up by hand with three commands:

```bash
ant auth login
ant apply agents environments
npm run dev
```

`ant auth login` handles Anthropic authentication, and the alternative is to export `ANTHROPIC_API_KEY` and put it in `.env` for the app. `ant apply agents environments` is a one-time step that creates one agent and one environment. After `npm run dev`, the app is at http://localhost:3000.